# Briefing: Representations and Commitments in CLA.md

**Document.** CLA.md, in the GitHub repository anthropics/claude-for-financial-advisors, is version 2.2 of an Individual Contributor License Agreement (CLA). It covers the Claude for Financial Advisors project, whose owner and manager is Anthropic, PBC, the "Company." A Contribution is an original work intentionally submitted for Anthropic's products, and those products are called the "Work."

**What Anthropic commits to.** The Contributor accepts the terms for present Contributions and future ones. In exchange, Anthropic agrees not to put Contributions to a use contrary to the public benefit or inconsistent with the bylaws it had in effect when the Contribution was made.

**Entitlement (Section 4).** The Contributor represents legal entitlement to grant the license. Where an employer has rights to intellectual property that includes the Contributions, the Contributor further represents one of three things: permission to contribute on that employer's behalf, a waiver of those rights by the employer for the Contributions, or a separate Corporate CLA that the employer executed with Anthropic.

**Originality (Section 5).** Each Contribution is represented as the Contributor's original creation, with section 7 handling submissions on behalf of others. Submissions must include complete details of any third-party license or other restriction tied to any part of the Contributions, to the extent the Contributor is personally aware of it. Related patents and trademarks are named as examples.

**The Contributor's patents (Section 3).** Anthropic and recipients of its distributed software get a patent license to make, have made, use, offer to sell, sell, import, and otherwise transfer the Work. It is perpetual, worldwide, non-exclusive, no-charge, royalty-free, and irrevocable except as Section 3 itself states. Only claims licensable by the Contributor are reached, and only those necessarily infringed by the Contribution alone or combined with the Work it was submitted to.